Bakers use a kitchen tablet to scale recipes: "double this," "convert cups to grams." The developer is looking for the request setting that keeps Claude Sonnet 5.6 from deliberating over such small jobs.

That setting is effort, the only request parameter that controls how much Claude Sonnet 5.6 thinks. Thinking can't be switched off or given a budget on this model, so `low` effort is the way to minimize it. With the Python SDK:

```python
client.messages.create(
    model="claude-sonnet-5-6",
    max_tokens=4096,
    output_config={"effort": "low"},
    messages=[{"role": "user", "content": "Double this recipe: ..."}],
)
```

At `low`, Claude Sonnet 5.6 thinks less and can skip thinking on simpler requests. The cost is that it also checks its work less, which matters when the output is a quantity of flour, so the developer should test conversions before relying on them.